**Organization settings > Office agents**

Organization settings > Office agents is the page in the Claude.ai admin console where an organization administrator of a Claude Enterprise (OAuth) organization sets a custom OpenTelemetry collector for Office agents. The setting applies organization-wide. `otlp_endpoint` takes the base URL of the OTLP collector; the add-in appends `/v1/traces`, and HTTPS is strongly recommended. `otlp_headers` is optional and holds authentication headers in the OpenTelemetry spec format:

```
key1=value1,key2=value2
```

The protocol must be HTTP-based OTLP.